A confirmed commercial rate in the Claude for Manufacturing `onboarding` skill always carries two labels: the name of the person who gave it and the date. If the person hasn't said who is providing the rates, Claude asks, "And who should I put down as the source for these?" It is told never to infer the name. The rates (labor, burden, margin rules and downtime cost per hour) are written to the plant profile as confirmed only on an explicit yes.